**Questions from non-lawyers about the ip-legal trademark clearance skill**

*How does the skill know that I am not a lawyer?*
The `clearance` skill, a first-pass trademark triage in the ip-legal plugin of Anthropic's claude-for-legal repository, instructs Claude to read `## Who's using this` before issuing output. A Role of Non-lawyer there activates what the skill calls the non-lawyer gate.

*What warning does the gate give?*
It opens with "This output is a research triage, not legal advice." It goes on to say that adopting, filing or investing in the mark on this triage alone carries legal consequences, including an infringement suit over a mark that "passed" the check. A registered trademark attorney needs to evaluate before you move.

*Will I get a reduced version of the analysis?*
No. Claude is told to hand over the full triage memo together with a short brief for your attorney, and to hold none of the analysis back.

*Can the skill file my application?*
It cannot. The skill treats filing a trademark application as an attorney's task and only informs the decision to file.

*Where do I find an attorney?*
According to the gate's text, your professional regulator's referral service is the fastest starting point for finding a licensed attorney, solicitor, barrister or other authorised legal professional. That means the state bar in the US, the SRA or Bar Standards Board in England & Wales, the Law Society in Scotland, Northern Ireland, Ireland, Canada or Australia, or your jurisdiction's equivalent. INTA, the International Trademark Association, also maintains a member directory of registered trademark practitioners.